**Two views of the unified Claude experience: team members and administrators**

The unified Claude experience for Claude Enterprise joins Claude chat and Claude Cowork. Its agentic work runs in a cloud environment managed by Anthropic, and that design means different things to the people who use Claude and to the people who govern it.

**Team members** get a single Claude across web, desktop, and mobile. Picking chat or Cowork at the outset is no longer required, and the same conversation can take a brief question or an entire project. Cloud execution also frees a task from any one device. Someone can close their laptop while the work continues, then resume from the web, the desktop, or a phone.

**Security teams** are affected by the fact that the work is in one place. Anthropic says that running agentic work in a single Anthropic-managed environment gives them central visibility and controls over it. Those who need the complete architecture can find it on the Anthropic Trust Center, in the security best practices guide.

**Claude Enterprise admins** decide who has access, which they control by role, and they handle the rollout in Organization settings. One group is an exception to the change: an organization that uses zero data retention for Claude Code remains on its current configuration.

| Audience | What the unified experience provides |
|---|---|
| Team members | One Claude, with work that continues after a laptop closes |
| Security teams | Central visibility and controls, per Anthropic |
| Admins | Role-based access and rollout management |